**My logs show something called `tool_reference`. What is it, and how many should I expect per search?**

A `tool_reference` block is how the Claude API reports a match from the tool search tool. Claude issues the search, the API runs it, and each matching tool comes back as one of these blocks. The API then expands the references into full tool definitions automatically, so your code has no lookup to perform.

Expect up to 5 per search by default. That number can change, because Claude can set a `limit` in its search input. This holds for both variants, `tool_search_tool_regex_20251119` and `tool_search_tool_bm25_20251119`, which are available on Claude 4.5 and later models.